Support teams at a telecom operator share reusable sets of instructions, repositories and plugins for Claude in Slack. A developer wants alerts in three situations: a set is added to a channel, taken off one, or edited.

Those sets are Claude Tag Bundles, which Activity Feed event names call proxy profiles. Each alert has its own event:

- `ccr_agent_proxy_profile_bound`: a Bundle is attached.
- `ccr_agent_proxy_profile_unbound`: a Bundle is detached.
- `ccr_agent_proxy_profile_updated`: a Bundle's instructions, repositories, or plugins change.

Attaching a Bundle with the Claude Tag API records `ccr_agent_proxy_profile_bound` and nothing else, so the "added" alert listens for that event alone. Removing a whole channel detaches its Bundles without a separate event for each. The feed needs the organization's Compliance API to be on, and the Claude Tag API is a beta restricted to Claude Enterprise organizations.